Two tools with Figma in their names, `get_figma_connection` and `ask_question_about_figma`, sit in the same Claude connector as three tools for questions and conversations: `list_conversations`, `ask_question` and `get_interview_transcript`. That connector, which supports one-on-one interviews with digital twins (models of users built from a company's data), is august Digital Twins in the Claude plugin marketplace.